**Got a compaction block with nothing in it**

*Q: First week with message threads on the Claude API. I turned on the `compact_20260112` edit, everything ran normally for ages, and then a response came back with a `compaction` block whose `content` is `null`. Do I build the next thread from that?*

Don't. A `null` `content` means the API stopped at the trigger but wrote no summary, so a thread started from that block would hold none of the conversation.

The quiet stretch was expected: under threshold compaction (beta), a thread works as usual until input tokens reach the trigger. At that point the API normally writes the summary and stops with `stop_reason` `"compaction"`. Inspect every response for the block itself, because `stop_reason` can be `"refusal"` if safeguards blocked the summary. One way forward is to send the same request again, though the summary call might fail again.